**The Seg-1 visual-approval gate**

The Seg-1 visual-approval gate is a hard stop in the QuickDesign UGC video pipeline, found in the quickdesign plugin in anthropics/claude-plugins-community. It applies to multi-segment plans: once Segment 1 renders, Claude does not move on to audio extraction or to Segments 2..N. Voice continuity locks Segment 1's audio into every later segment, so a wrong voice, wrong avatar identity, mispronounced word or off-brand framing would multiply the wasted spend by N. Single-segment plans skip the gate. Auto mode does not compress it.